**Entra ID user is in the right group but gets no role**

*Strange one: our longest-serving engineer, who is in tons of groups, is the only person who matches nothing in `roles` on our self-hosted Claude Managed Agents server. What's happening?*

Microsoft Entra ID drops the `groups` claim from a token when the person is a member of many groups. With no groups to read, the server finds no matching `roles` entry (the mapping from group to role) for that person.

Either of two changes prevents it. You can configure Entra ID to emit only the groups assigned to the application. Alternatively, assign app roles to people in Entra ID and make the server read those in place of groups, by adding this to the issuer entry under `auth.issuers`:

```yaml
groups_claim: roles
```